**We already have a back end**

*Our company runs its own API servers and wants the app's Claude traffic to pass through them. I only know about App Attest and raw keys. Is there a third option?*

There is: `.proxied`. In Claude for Foundation Models, the beta Swift package for Apple's Foundation Models framework on OS 27, the `auth:` parameter of `ClaudeLanguageModel` accepts three modes. `.appAttest` ships without a back end, `.apiKey` is for development iteration only, and `.proxied` routes requests through your own back end.

```swift
ClaudeLanguageModel(
  name: .sonnet5,
  auth: .proxied(headers: ["X-App-Token": "..."]),
  baseURL: URL(string: "https://api.example.com/claude")!
)
```

The relay at `baseURL` adds the Claude API credential server-side, so the app ships no key. The `headers` go out on every request so that your proxy can authorize the caller.